**Marking off the question and the retrieved text in a prompt for Claude**

A prompt that carries an instruction, a user's question and a passage pulled from a document can mark each piece separately. One way to do so is to state the task in a plain first line, enclose the question in one pair of tags and enclose the passage in another. The Claude Academy course on Claude with Google Cloud's Vertex AI uses this arrangement in its retrieval-augmented generation (RAG) example: the first line reads "Answer the user's question about the financial document.", `<user_question>` holds the question, and `<report>` holds the retrieved chunk.